`anthropic.BetaAgentNewParamsToolUnion` is the element type of the `Tools` slice for a Claude Managed Agents agent in the Go SDK's beta API. An element can set `OfAgentToolset20260401` for the agent toolset, which includes tools such as web fetch and web search, or `OfMCPToolset` for the tools of a declared MCP server. One slice accepts both kinds as separate elements.

```go
Tools: []anthropic.BetaAgentNewParamsToolUnion{
    {OfAgentToolset20260401: &anthropic.BetaManagedAgentsAgentToolset20260401Params{}},
    {OfMCPToolset: &anthropic.BetaManagedAgentsMCPToolsetParams{MCPServerName: "github"}},
},
```

Here `"github"` is the `Name` of a server listed in the agent's `MCPServers`.